`BASH_DEFAULT_BACKGROUND_TIMEOUT_MS` raises Claude Code's 30-minute default time limit for background commands in unattended sessions. To do so, set it above `1800000` milliseconds. Foreground timeouts are not changed. The value cannot exceed the background maximum, which is 2 hours by default. A `-p` run whose prompt you pass as text ignores the variable, and it requires Claude Code v2.1.336 or later.